Three unlabeled Claude keys turned up in a config file that a fitness-coaching app's agent reads in its sandbox. Nobody can say whether they are the company's own.

Ownership matters when migrating a `limited` cloud sandbox in Claude Managed Agents (beta), because calls that use another organization's key have to move out. For any key that isn't a Claude Code routine token, the check goes like this:

1. From outside the sandbox, call the Claude API with the key.
2. Read the `anthropic-organization-id` response header.
3. In the Claude Console's Organization settings, find the **Organization ID** of the session's organization, meaning the one that runs the session.

Differing values mean another organization owns the key, unless that organization is on the trusted organizations list. Skip this test for tokens sent to `/v1/claude_code/routines/` URLs, since a valid request with one starts a run.